# Troubleshooting: surprises after dropping the Skills beta header

These entries apply to Claude API clients that manage Agent Skills through the Skills API and have stopped sending `anthropic-beta: skills-2025-10-02`.

**Deleting a version returns 400.** The version is probably the Skill's only one. The beta permits that deletion and leaves an empty Skill, but without the header it is refused. Upload a replacement version first, or delete the Skill itself.

**A Skill disappeared with its full history.** Deleting a Skill now removes all of its versions in the same call. The 400 error returned while any version exists belongs to the beta only.

**A saved page cursor fails, or paging logic breaks.** Cursors do not carry over between the two response shapes. Lists are now `{ data, next_page }`, without the beta's `has_more`. The `limit` ranges from 1 to 1,000 and defaults to 20.

**The first listed version is not the original.** Versions come newest first; oldest first is the beta order.

**Stored version references look different from new ones.** Beta URLs identify versions by epoch-microsecond strings, while current URLs use version IDs of the form `skver_...`. IDs saved during the beta with the `skill_version_` prefix are still valid input.

**Two Skills share a label.** This is allowed. `display_name` (255 characters at most, taken from the `SKILL.md` `name` if omitted) is not unique, unlike the beta's `display_title` (64 characters at most, unique per workspace).

**An upload has no wrapping folder.** Nothing needs fixing: `SKILL.md` may be at the upload's root. Only the beta requires a top-level directory matching the Skill `name`, and stored paths do not differ.